Leave a CloudFormation template or Terraform file unrun, and get in touch with your Anthropic account team, if the roles it defines have fixed names like `anthropic-efs-ingest`. Roles on a bucket able to receive Transcripts and Safety Cases have names starting with `anthropic-efs-<RoleDigest>-`. The warning covers customer-owned Amazon S3 storage for Enterprise Frontier Safeguards (in beta), and it holds even when the file came directly from the **Connect storage** dialog.